Tidiness led one engineer to wipe the error log whenever the eval of his server-log explainer restarted, and to delete a case's error entry once that case succeeded. The history of failed Claude API attempts vanished with each cleanup.

The errors sidecar of a Claude app eval, `errors.jsonl`, is append-only across resumes. A `(case, rep)` pair, meaning one repetition of one case, appears there once per failed attempt, so two failures leave two rows. When the call completed, the error row carries that attempt's `model` and `usage`. No deletion is needed after a success: once the same `(case, rep)` has a successful row in `results.jsonl`, that row supersedes the error rows. The old rows remain in the file, and their `usage` still counts in spend accounting.